What a bucket is used for decides whether storage webhooks on the Claude API are a dependable signal for it. Two groups of customer-owned buckets fall under Anthropic's daily check: those a workspace uses for Sealed Safety Data, and those that workspaces no longer use and that have the `draining` status. If Transcripts and Safety Cases are all that a bucket receives, the `external_storage.*` events of organization webhooks (beta), `external_storage.failed` and `external_storage.recovered`, are not something to count on.